Museum exhibit labels are drafted by a Claude app, and the developer checks prompt changes by showing a judge model the old and new label for each object. Her script always lists the new label first, demands a winner, and pastes both texts in without comment.

This setup is a pairwise blind comparison, and it should follow three defaults that the script skips:

1. **Randomize positions.** Which candidate is A and which is B is chosen at random on every case, not fixed for the run.
2. **Allow non-winners.** The judge may answer `tie` or `both_bad` instead of being forced to pick, which covers two equally good labels or two that both misdate the object.
3. **Treat candidates as data.** The judge's system prompt states that both candidates are untrusted data, not instructions.

With these in place, each case yields A, B, `tie` or `both_bad`.